**Q: I open a new req almost every month. Pointing Claude Cowork at one role's folder works fine, but is there a better arrangement for someone who does this constantly?**

Yes: create a Cowork project from the parent Hiring folder. With a project built there, your templates and instructions stay attached. For a single role, the usual setup is a working folder such as `Hiring / Senior-PM-Growth`, which Claude Cowork reads during the intake and writes the finished role spec back to. The project is the option for people who open roles regularly, and it should be made from the parent, `Hiring`, which sits above those individual role folders.